Three advisors share one large household at a team practice, and an associate wonders whose name will land at the top of the write-up for its latest portfolio changes. In the Claude for Financial Advisors plugin from Anthropic, the Rebalance Rationale Memo template settles this in its header line. The Advisor field reads:

```
**Advisor:** [name, only as the advisor gave it — otherwise leave this bracket for them]
```

The instruction tells Claude to enter the name only in the form that the advisor supplied. If the advisor has given no name, the bracket is to stay in place so that the advisor can complete it. For this team, the responsible advisor either states a name while working with Claude or fills in the bracket afterward. The same header marks the memo as a Claude draft for advisor review.